**Configuration profiles for a Linked billing access token**

A configuration profile can include a credentials file that holds a Linked billing customer's OAuth access token, the credential that bills only that customer. Three clients can read the token from it: the Anthropic SDK, Claude Code, and the Claude Agent SDK. When your back end writes a refreshed token to the file, the SDK picks it up without a restart. Linked billing is part of Claude Platform OAuth, which is in beta.